On finding a revision mismatch, the `supplier-quote-request` skill in Claude for Manufacturing tells Claude to name both revisions, both sources and both dates, and not to resolve the conflict. The skill treats it as a controlled-document question whose owner is someone other than the skill. Its sample report closes by routing the decision: "I need document control to confirm which revision this sourcing action is against before anything goes to a supplier."